**Add key and Verify in the Claude Console**

**Add key** and **Verify** are two Claude Console actions for customer-managed encryption keys (CMEK) on Claude Platform, and each has an Admin API counterpart. **Add key** does the same thing as creating an external key, which the Python SDK exposes as `client.organization.external_keys.create`. **Verify** does the same thing as validating an external key, available in Python as `client.organization.external_keys.validate`.